**We're going from Claude Opus 4.6 to Claude Mythos 5.2. Is there a quick before-and-after test for prompt size?**

Yes: count one request twice and change only the model. The Claude token counting endpoint applies the tokenizer of the `model` you pass, so the two `input_tokens` values show the difference for your own content. In Python:

```python
import anthropic

client = anthropic.Anthropic()

for model in ["claude-opus-4-6", "claude-mythos-5-2"]:
    response = client.messages.count_tokens(
        model=model,
        system="You are a scientist",
        messages=[{"role": "user", "content": "Hello, Claude"}],
    )
    print(model, response.json())
```

Swap in a request from your workload and compare the two numbers. Claude Mythos 5.2 uses the tokenizer introduced with Claude Opus 4.7, which counts roughly 30 percent higher than models before Claude Opus 4.7, but the exact increase depends on the content. Both values are estimates.